**My plan in Rust was to build the schema manually, attach it to the Claude request, then deserialize the text myself. Is there a shorter route?**

Yes: `parse::<T>()` in the Claude Rust SDK handles all three steps of a structured outputs call. Your type needs to derive `serde::Deserialize` and `schemars::JsonSchema`:

```rust
use schemars::JsonSchema;
use serde::Deserialize;

#[derive(Debug, Deserialize, JsonSchema)]
struct Invoice {
    vendor: String,
    paid: bool,
}

// inside an async fn, with `client` and `params` built
let response = client.messages().parse::<Invoice>(params).await?;
println!("{:?}", response.parsed_output?);
```

Naming `Invoice` in `parse()` tells the SDK which schema to use. It transforms that type's schema, sends it as `output_config.format`, and returns the deserialized `Invoice` in `parsed_output`. Here `params` is an ordinary `MessageCreateParams` with a model such as `Model::ClaudeOpus5_6`, a token limit, and your messages.